**`user` as the role for most people**

`user` is the role to give most callers of a self-hosted Claude Managed Agents server. It differs from `developer` if the server forwards session metadata to other services in request headers or agent tokens. A `user` who sets one of the forwarded keys receives a `403` error, while a `developer` can set them to any value. Since the receiving services might rely on those values, `developer` is for people trusted to choose them.